**Q: We skipped a run last Tuesday. I'm guessing the morning-plant-pulse trend line just breaks there instead of dropping to zero?**

That's right. The Trend panel on the Operations Command Center, from the morning-plant-pulse skill in Claude for Manufacturing, follows the rule "A gap is drawn as a gap." Three situations break the line: a day with no record, a record stored with `data_complete: false`, and a null metric. None of them is plotted as zero, and the line is never interpolated across them.

In the table under the chart, the cell for that day reads *not computed* or *no run for this day*, together with the reason taken from the record's `gaps`.